# Decision guide: which Claude Code event answers an administrator's question

Two Claude Code OpenTelemetry events describe how an organization's configuration plays out on each machine. Both go only to the telemetry backend you configure.

## "Is old session data being cleaned up?"

Use `claude_code.retention_sweep` (`event.name` `"retention_sweep"`), available in v2.1.227 or later. Claude Code logs it once for every run of the retention cleanup sweep, the job that deletes session transcripts and other application data older than `cleanupPeriodDays`.

## "Which policy is this machine on, and why won't it start?"

Use `claude_code.managed_settings_resolved`, available in v2.1.274 or later. It reports the managed settings that a session resolved, and it suits three searches:

- machines whose managed settings come from a source you didn't expect;
- machines where the policy helper is failing;
- the reason a particular machine refused to start.

Claude Code logs it at session start, logs it again if the managed settings or the policy helper's state changes while the session runs, and logs it when it declines to start or ends the session for a reason that `error.type` lists. Refusals in an interactive session in an untrusted folder are not exported, so that case leaves no refusal event.

## "How do I keep cleanup running despite broken settings files?"

Put `cleanupPeriodDays` in managed settings. The managed value fixes the retention period, and a broken or invalid settings file in a lower-priority scope no longer stops the sweep. The two events then work together: `claude_code.managed_settings_resolved` shows which managed sources a machine is running on, and `claude_code.retention_sweep` shows whether the cleanup ran there.